**Q: Registering end customers sounds like an admin job, so I planned to call `/v1/user_profiles` on the Claude API with my Admin API key. Is that the right credential?**

It isn't. User profiles, which attribute requests to your end customers, are a separate API from the Admin API, and their endpoints don't take an Admin API key. On the Claude API, `/v1/user_profiles` accepts either of two credentials:

- a Developer API key
- a token with the `workspace:developer` scope

The credential has to come from a person or a service account that holds the developer role or a higher one. Swap out the `sk-ant-admin...` key for one of these before making the call.